Setting up an organization at `platform.claude.com/settings/organization`, the Claude Console's Organization settings page, is the first step for someone who has only an individual Console account and wants administrative API access. Until then, the account has no way to create the key. Companies that already run a Claude Console organization can simply use that one. A claude.ai Team plan organization is excluded. These rules govern the Admin API and its credential, the Admin API key.